Partials are passages that several skills in the Claude for Financial Advisors plugin share. They are stored in the `partials/` folder of the repository. Each partial is attached at the point where a skill's `SKILL.md` file names it, using this form:

```
@${CLAUDE_PLUGIN_ROOT}/partials/<path>
```